**DESKSHARE in Zoom RTMS**

DESKSHARE is the screen share flag, with value 4, in the `media_type` bitmask of the Zoom RTMS handshake. Screen share is separate from video, so the troubleshooting guide in the Zoom Plugin for Claude tells an app that receives no screen share data while sharing is active to include DESKSHARE in `media_type`. Three values that do so are shown here.

```javascript
media_type: 4   // Just screen share
media_type: 5   // Audio + screen share
media_type: 32  // All media
```